Before each board meeting, a nonprofit's development manager needs a short deck with particular titles, figures and charts on particular slides. A volunteer programmer is automating it with Claude and asks how much detail the request should carry.

Anthropic's PowerPoint Skill (`pptx`) creates the presentation. The Claude Cookbook notebook "Claude Skills for financial applications" (October 15, 2025, Python) prompts it by stating the slide count first, then spelling out each slide's title, subtitle, metrics, bullets and chart type, and ending with a design note. A shortened version of its prompt reads:

```
Create a 3-slide quarterly metrics summary presentation:
Slide 1:
- Title: "Q4 2024 Metrics Summary"
- Subtitle: "Automated Reporting Pipeline Demo"
Slide 2:
- Title: "Key Performance Indicators"
- Add a simple bar chart comparing Q3 vs Q4 revenue
Slide 3:
- Title: "Quarterly Trend Analysis"
- Line chart showing revenue growth Q1-Q4
Clean, data-focused design.
```

The volunteer requests the Skill with `[{"type": "anthropic", "skill_id": "pptx", "version": "latest"}]`.